An engineering manager in another time zone could not travel to California in May 2026. She wants to know whether her team can still hear from the people who build Claude, or whether attending in person was the only option.

Recordings exist. Code w/ Claude is Anthropic's developer conference, and material from Code w/ Claude 2026 San Francisco was recorded and is available to replay. Anthropic describes the recorded material as "keynotes, demos, and conversations with the teams behind Claude."

That gives the manager three kinds of content to offer her team: the keynotes, the demos, and the conversations with Anthropic's Claude teams. The third kind speaks most directly to her question. Because the recordings are ready to replay, her engineers can watch them without having been in San Francisco for the event.